Knowledge that starts out good by default and then adapts until it suits a team better than the defaults would: this is the goal Andrew Qu of Vercel gave for his agent-skill registry. The mechanism is simple. Each install places a local copy of the skill with the user, who is free to change it to match their codebase. Qu told Anthropic that the registry, skills.sh, was designed this way from the start.